**Handling a linked path after `Restored the code, but skipped N files`**

This `/rewind` warning in Claude Code calls for different handling depending on who made the link involved. If the skipped path is a link you created, or goes through one, such as with a dotfile manager or pnpm, ask Claude to reverse its edits or edit the file yourself. If you didn't create the link, inspect the path before trusting its contents.